**Argument order for `installation_settings.update` in Python**

*`list` takes the plugin ID first. Same for `update`?*

No. When you set an installation setting through the Claude Enterprise Plugins API with the Python SDK, the positional argument is the target, meaning whom the setting covers. The plugin ID and the preference follow as keywords:

```python
import anthropic

client = anthropic.Anthropic()

setting = client.organization.plugins.installation_settings.update(
    "rbac_group_01F3xQqQzXyWvUtSrQpOnMlK",
    plugin_id="plugin_01Hq3vX8kZcN2mB7pR4tY9wL",
    installation_preference="available",
)
print(setting.installation_preference)
```

This example sets `available` for one group. To write the organization-wide setting, pass `"organization"` in the first position instead of the `rbac_group_` ID. The plugin must be organization-owned, and your Enterprise Admin API key needs the `write:plugins` scope.